**Learning how inherited code works before editing it**

Someone who inherits a payment system may need to grasp its retry behavior before touching it: where execution enters, how it branches, which edge cases exist, and what else in the system it connects to. Asking "walk me through how the payment retry logic works" in Claude Code, the coding agent from Anthropic, produces that plain-language account after the agent finds and reads the relevant files. To drill into a detail, the developer continues with a narrower question, for example "where does X get set."